# Comparison: Editing a Claude Memory File by Text, by Line or as a Whole

Three commands of the Claude API memory tool (`memory_20250818`) can change what a file under `/memories` says. Claude requests them, and your client-side handler carries them out. They differ in how they locate the change. The reply strings below are recommendations that an application may reword.

## By matching text: `str_replace`

```json
{"command": "str_replace", "path": "/memories/preferences.txt", "old_str": "Favorite color: blue", "new_str": "Favorite color: green"}
```

The target is `old_str`, which must occur verbatim and only once. Zero matches yield ``No replacement was performed, old_str `{old_str}` did not appear verbatim in {path}.`` Several matches yield ``No replacement was performed. Multiple occurrences of old_str `{old_str}` in lines: {line_numbers}. Please ensure it is unique``. Leaving out `new_str` turns the call into a deletion of `old_str`. A successful edit returns `The memory file has been edited.` plus a snippet with line numbers.

## By position: `insert`

```json
{"command": "insert", "path": "/memories/todo.txt", "insert_line": 2, "insert_text": "- Review memory tool documentation\n"}
```

The new text lands after line 2, and `0` would put it at the top. Success returns `The file {path} has been edited.` Acceptable positions run from 0 through the file's line count. Anything else gets ``Error: Invalid `insert_line` parameter: {insert_line}. It should be within the range of lines of the file: [0, {n_lines}]``.

## As a whole: `create` on an existing path

Whether this changes the file depends on your handler. Claude's tool description says that `create` "creates or overwrites", so the call can arrive for a path already in use. The reference handler behavior declines with `Error: File {path} already exists`, and overwriting is permitted as an alternative.